A Claude Tag channel that relies solely on personal connectors, the tools each member has linked to their own Claude account, suits closely supervised work, according to Anthropic. Its example is collaboratively drafting an RFP response, which may require pulling data from pricing or other sensitive sources that are not provisioned to the entire Slack channel. Anything Claude posts is still visible to everyone in the channel.